A couple of minutes was enough, by Hebbia's account in July 2026, to produce a CEO pitch deck, a financial model and internal research, once the job was codified as deterministic agentic steps in its Matrix product. The comparison points were 2-3 days for a junior banker before AI, a first draft arriving 12 to 24 hours sooner in the pre-Opus days, and roughly one day end to end with earlier Opus models on Hebbia. According to Divya Mehta, Hebbia's founding product manager, the timeline tightens further with Claude Fable 5.